A project tag filter in the Usage and Cost Analytics API on Claude Platform (beta, header `analytics-usage-cost-2026-08-24`) selects usage by a tag key and a tag value. Values are case-sensitive, so a filter whose value differs from the real one in uppercase or lowercase letters can come back with no rows. The key matters too. When the organization hasn't created the tag key, a value sent on that key matches nothing. Both the value's case and the key should be checked when the result is empty.